# Testing Claude Code Slash Commands in Levels

A slash command in Claude Code is a Markdown file, optionally headed by YAML frontmatter, that a user invokes by typing `/` and its name. Anthropic's claude-plugins-official GitHub repository contains a plugin called plugin-dev, and that plugin's command-development skill includes a reference file, testing-strategies.md, devoted to testing such commands before deployment and distribution. The file argues that testing ensures commands work correctly, handle edge cases and provide a good user experience. It adds that a systematic approach catches issues early and builds confidence in a command's reliability.

The guide arranges testing into numbered levels, and the first four move from the file on disk to the command's behavior.

Level 1, syntax and structure validation, looks at the file itself. It covers the YAML frontmatter syntax, the Markdown format, and the file's location and name, for instance a `.md` file inside `.claude/commands/`.

Level 2, frontmatter field validation, moves from the shape of the frontmatter block to its contents. The tester confirms that field types are correct, that values fall in valid ranges, and that required fields, if there are any, are present.

Level 3, manual command invocation, is where the command first runs. Three outcomes are checked: the command is listed in `/help`, it executes without errors, and its output is what the author expected.

Level 4, argument testing, concerns the input a user types after the command name. Positional arguments such as `$1` and `$2` should work, and `$ARGUMENTS` should capture all of the arguments. A call with missing arguments should be handled gracefully, and invalid arguments should be detected.